Marisol runs a regional trade show, and every registration, ticket and session lives in Salesforce. Whenever she wants Claude's help with a question about attendance, she downloads a spreadsheet and pastes rows into the chat, and she would like to skip that step.

Blackthorn Forge MCP for Native Salesforce Event Management is made for this. It is Blackthorn's MCP server, a service that gives Claude a set of tools, and it is listed in the Claude marketplace with an "Add to Claude" link. Blackthorn Events turns Salesforce into an event platform, and the server lets Claude operate that platform directly, with no exports and no copy-paste. Through it, Claude can create, query and report on events, attendees, tickets, sessions, forms and email campaigns. All of this runs live against Marisol's own Salesforce org, so she would not need the spreadsheet.